The Railway plugin for Claude Code is used through natural language: the user asks Claude to manage their Railway infrastructure. Example prompts from its marketplace listing include "Deploy my app to Railway", "Create a new Postgres database for my project", "Check why my deployment is failing", "Show CPU and memory metrics for my service" and "Create an S3 bucket in the Amsterdam region".